Hana publishes an official Claude Code plugin and copied an event name from the CLI's own analytics, prefix included. Her call is rejected, and she wants the list of what to avoid.

For an official plugin, Claude Code's `telemetry` mod refuses three things. One is an event already named `tengu_…`. Another is a property under a name the CLI reserves, in any letter case; under some of those names only a Choice is refused. The third is a Choice that names a model. A Choice is a string named together with the list it is chosen from. The refusal names the key that was sent, so Hana can find the offending field.

The plugin id used is that of the copy that made the call. Another plugin with the same name is served, or refused, as itself.